**`cmek_key_disabled`**

`cmek_key_disabled` is a 400 error on Claude Platform for customer-managed encryption keys (CMEK). It signals that your key management service refused Anthropic's call.

```text
Customer-managed encryption key is disabled or revoked. Re-enable the key to restore access.
```

Work through the causes in this sequence:

1. The key is disabled.
2. Anthropic's access to the key was removed.
3. On AWS KMS, the key policy lists workspaces but omits this one.
4. On AWS KMS, an IP condition blocks Anthropic's outbound IP addresses.